# Troubleshooting: which Claude Code limit did I hit?

Three situations in Claude Code can look like running out, and each has its own remedy.

## A "limit reached, resets at *time*" message appears

**Applies to:** users signed in with a Claude Enterprise seat, which draws on a pool of usage that resets on a rolling window.

**What to do:** read the reset time in the message. Until then, run `/model`, which lists the available models and switches among them, and choose a lighter one. Falling back to an API key for a while is also possible, but only if your organization permits it.

## Spending is higher than expected

**Applies to:** users signed in with an API key (Console, Bedrock, Vertex or Microsoft Foundry), who pay per token.

**What to do:** API key usage has no cap, so nothing will stop the session for you. Run `/cost` to see the current session's token and dollar usage, and check the Console or cloud-provider dashboard. The cause of a surprisingly large number is almost always a very long session that was never cleared.

## The context window is full

**Applies to:** any sign-in method. The context window is the most text the model can consider at once, and filling it is a separate matter from reaching a usage limit.

**What to do:** `/context` shows what is currently loaded. Run `/compact` to summarize the history and continue working. If the older history is no longer needed, run `/clear` to begin a fresh conversation, which keeps project memory. `/clear` cannot be undone, so copy out anything you may want first.